**Which groups can my Enterprise Admin API key reach?**

*Our key was created for just one of our Claude Enterprise organizations. Can it work with groups at all? And what does `rbac` stand for in the paths?*

The letters stand for role-based access control: groups are what connect members to custom roles, hence the `rbac` in endpoint paths and scope names. Your single-organization key can hold both group scopes, `read:rbac_groups` and `write:rbac_groups`, and with them it reaches the groups available to that organization. Groups themselves are not owned by one organization. They belong to the parent organization and every organization beneath it. To reach all groups through the Admin API, use a key that works across all organizations.